Nadia sells specialty tea on Shopify, both as single tins and in gift sets made up of those same tins. After a holiday rush with many returns, she wants to know how much really sold. The inventory-planner skill in Anthropic's Small Business plugin watches for two things in Shopify data that affect her answer. Cancelled and refunded orders are excluded from units sold. Bundles and kits need a question first, because a bundle sale consumes component stock: each gift set takes tins off the shelf. If a store uses bundles, as Nadia's does, the skill tells Claude to ask how components are tracked before trusting the numbers.